A freelance developer, Tomasz, has written code that creates, reads, updates and deletes people in a client's HubSpot account. The client now asks for the same handling of sales calls, orders and a record type that the client defined. Tomasz wonders whether each needs its own code.

It does not. According to the hubspot-api reference in Anthropic's claude-tag-plugins repository, HubSpot's v3 object CRUD endpoints under `/crm/v3/objects/{type}` have the same shape for `contacts`, `companies`, `deals`, `tickets`, `products`, `line_items`, `quotes`, `calls`, `emails`, `meetings`, `notes`, `tasks`, `communications`, `feedback_submissions`, `leads`, `goals`, `orders` and `carts`. Custom objects share that shape too, written as `2-<n>` or `p_<name>`. Tomasz can treat `{type}` as a variable:

```
GET /crm/v3/objects/calls
GET /crm/v3/objects/orders
GET /crm/v3/objects/p_<name>
```